**What does Claude for Legal actually include, and where should I start reading?**

Claude for Legal lives in Anthropic's GitHub repository anthropics/claude-for-legal. Its QUICKSTART.md counts the contents as 12 practice-area plugins, 5 managed-agent cookbooks and 16+ connectors. Start with QUICKSTART.md, which is billed as a 60-second install guide that gets you to the point of using your plugins. README.md is the full reference, so go there once a plugin is installed and you want detail beyond the install steps, the plugin table and the troubleshooting list.